**Hand-authorability in the variant manifest**

The variant manifest contract in Anthropic's claude-for-manufacturing plugin is shaped by one constraint: its consumer, `trade-study-report`, is document-only, and a person can fill in a manifest by hand if no CAD backend is available at all. Three rules follow. The manifest must be a flat table that a mechanical engineer can fill in a spreadsheet, not a CAD-internal dump. Every CAD-specific field must be optional. And the consumer must not require anything only a CAD tool could produce.